Someone inspecting HTTP traffic from a C# application that calls the Claude API may see headers such as `X-Stainless-Lang`, `X-Stainless-OS`, `X-Stainless-Arch`, `X-Stainless-Runtime`, `X-Stainless-Runtime-Version`, `X-Stainless-Package-Version` and `X-Stainless-Timeout`. These come from the Anthropic C# SDK, which began sending them, together with `User-Agent`, in version 10.0.1 on 2025-11-18. If `x-stainless-retry-count` appears as well, that addition was reported in version 12.0.0 on 2025-12-10.